**How do I tell how much Claude actually thought on a request?**

*I turned on adaptive thinking in the Messages API. Some answers come back quickly and some don't. Is there a number I can log?*

Yes. With adaptive thinking, Claude decides per request whether to reason and for how long, and the response reports the result in `usage.output_tokens_details.thinking_tokens`:

```json
{
  "usage": {
    "output_tokens": 505,
    "output_tokens_details": {
      "thinking_tokens": 163
    }
  }
}
```

This example response spent 163 tokens on thinking. Log the field over a sample of your real traffic. When you then change the effort level or your prompt, the shift in `thinking_tokens` across that sample shows what the change did.